**Q: Which parameters does the enterprise-search plugin send to a project tracker, and how do my filters translate?**

The search-strategy skill in Anthropic's enterprise-search plugin (anthropics/knowledge-work-plugins) uses `~~project tracker` as the placeholder for that tool and runs a task search with `text` and `workspace`. It adds `completed: false` for status queries and `assignee_any: "me"` for "my tasks" queries:

```
text: "API migration"
workspace: [workspace_id]
completed: false  (for status queries)
assignee_any: "me"  (for "my tasks" queries)
```

Three filters have listed translations. `from:sarah` maps to `assignee_any` or `created_by_any`. `after:2025-01-01` becomes `modified_on_after: "2025-01-01"`. `type:milestone` becomes `resource_subtype: "milestone"`.